**Q: None of my advisor calls are truncating, but I'd like to know how much headroom I have. Where do I look?**

Look in the response's `usage.iterations`. For each call that the executor model makes through the Messages API advisor tool (type `advisor_20260301`, beta), find the corresponding `advisor_message` entry and read its `output_tokens`. Compare that figure with the `max_tokens` you set on the advisor tool definition, which caps the advisor model's thinking plus text. Since the cap applies to every call independently, check entries one at a time instead of summing them. With a cap of 2048, for example, an entry showing 800 output tokens has plenty of room, while one near 2048 came close to being cut.